Every time the data team at a newspaper adds a plugin to its collection in Claude Enterprise, a home-made cron job notices and copies the same company-wide access setting onto it. The developer would like new plugins to pick up that setting unaided.

In the Plugins API (Claude Enterprise only), the collection is a marketplace, and its `default_installation_preference` does this. Any plugin in the marketplace that lacks its own organization-wide setting reports the default as its `organization_installation_preference`. That includes plugins added afterward, so the cron job is unnecessary.

Set the default with `POST /v1/organizations/plugin_marketplaces/{marketplace_id}` using an Enterprise Admin API key with `write:plugins`. It works on organization-owned marketplaces of both kinds: `manual` ones and ones synchronized from a repository. A member's personal marketplace is off limits and returns `403`, so a script looping over marketplaces should list them with `owner_type` set to `organization`.